"This channel obviously had configuration already," says a backend developer at a food delivery app. It was spun off from the main engineering channel with a model already picked, yet her first scripted edit was logged as if nothing had been saved there.

She is seeing `is_virtual` in the `updated_fields` of a `ccr_agent_updated` Activity Feed event for Claude Tag (the API is beta and limited to Claude Enterprise organizations). The name means nobody had stored a setting or attached a Bundle before the API request, and two things are excluded from "stored."

The first is the starting model of a code channel, meaning a channel started from another channel. The second is a reply mode that a person chose in Slack, which doesn't count even when a read returns it. Her channel had only the starting model, so `is_virtual` is accurate.